# Study sheet: which MCP Inspector CLI methods need companion flags

The MCP Inspector CLI sends a Model Context Protocol (MCP) server one request, chosen with `--method`. A companion flag supplies what that request needs. A helpful pattern: the methods that list a server's offerings run bare, and the methods that act on one item need a flag identifying it.

**Run with nothing extra**

- `tools/list`, where `--strict` makes the schema portability check a gate
- `resources/list` and `resources/templates/list`
- `prompts/list`
- `skills/list`, where `--verify` checks the returned skills
- `events/list`, which gathers every event type across all pages

**Identify the item by name**

- `tools/call` requires `--tool-name`. `--tool-arg` or `--tool-args-json` carries optional arguments, and `--load` repeats the call for load testing.
- `prompts/get` requires `--prompt-name`, with `--prompt-args` optional.
- `events/poll` requires `--event-name`, optionally with `--event-arg` and `--cursor`, and performs one poll of one event type.

**Identify the item by URI**

- `resources/read` requires `--uri`.
- `resources/directory/read` requires `--uri` and returns a single page. The previous page's `nextCursor` goes into the optional `--cursor` to continue.
- `skills/get` requires `--uri` and shares the `--verify` option.

**A special case**

`logging/setLevel` requires `--log-level` and applies only to the legacy protocol era. Modern servers opt in per request instead.

Paging differs between two of these methods: `events/list` walks all pages in one run, whereas `resources/directory/read` leaves the paging to the caller.

```bash
mcp-inspector --cli node build/index.js --method resources/read --uri "$URI"
mcp-inspector --cli node build/index.js --method skills/get --uri "$SKILL_URI" --verify
```